**Waiting versions**

A waiting version, in the Claude Enterprise Plugins API, is a plugin version that is stored while the served version (the one members receive) stays unchanged, pending its content scan. With content scanning on, a version saved in claude.ai or stored by a Git synchronization might wait. On an unpinned organization-owned plugin, such a version is served at once if it does not wait. Versions of member-owned plugins from those two origins can wait in the same way, and a version saved in claude.ai can wait on a pinned plugin too.